# How to validate the account-intelligence breakout in the Agent SDK workshop

These steps check that the agent in the account-intelligence breakout of Anthropic's Agent SDK workshop (anthropics/agent-sdk-workshop) behaves as the exercise expects.

**1. Start the breakout.**

```
./workshop breakout account-intelligence
```

The default task is account A-2201 (Pelledryn Data Sciences).

**2. Read the starting prompt.** The `SYSTEM_PROMPT` in `config.py` is a dig-deeper prompt, meaning that it sends the agent past the account record. Among its instructions are these three, where QBR stands for quarterly business review:

```
Review interaction history — support tickets, QBR notes, recent touchpoints
Check the sales playbooks for relevant signals — churn risks, upsell triggers
Don't just summarize the data — interpret it.
```

**3. Run the default task with that prompt.** The agent should flag the sponsor risk. A typical answer rates the account "At-risk (despite strong usage)" and is organized into health, signals, risks and a recommended play, with the executive sponsor's departure as the main risk.

**4. Strip the prompt to "summarize the account" and run A-2201 again.** This run should demonstrate the miss, with the sponsor departure left unreported.

**5. Try two other accounts.** A-3340 (Azurite Clinical Networks) is an obvious at-risk case and should be easy. For A-1908 (Glasswick Content Works), the agent should identify the expansion opportunity in interaction INT-0876.

**6. Ask for a ranking.** Given "Review all four accounts, which needs attention first?", the agent should put A-2201 at the highest priority despite its strong metrics.